**Coding agent on Claude Platform, needs to run shell commands and edit files. Which tools, and what comes with them?**

Look at the Bash tool and the Text Editor tool. Each one has a schema and a reference implementation, so you have both a defined shape and example code to work from. They differ in what else you need to study. The Bash tool carries security considerations, which you should read before wiring it into your agent. The Text Editor tool has a set of commands, so learn those along with its schema. A sensible order is to read each schema, go through each reference implementation, and then review the Bash security considerations against your design.